**`src/lib/` and the internal directories of `@anthropic-ai/sdk`**

`src/lib/` in the Anthropic SDK for TypeScript (`@anthropic-ai/sdk`) is public, with one exception: `src/lib/internal/`. The package's `exports` map blocks that subdirectory the same way it blocks `src/internal/`. According to the repository's CLAUDE.md, `src/internal/` is the home of SDK-only plumbing, `src/internal/utils/` holds shared primitives such as `sleep`, and `src/core/` is where a type belongs when it is part of the public API.